**Q: In a Cowork cloud session, my `PermissionRequest` hook allows the action and also sends a `setMode` update. The action goes through but the mode stays the same. Why?**

That behavior came with Claude Code 2.1.300 on October 14, 2026. In Cowork cloud sessions, a `setMode` update included in a `PermissionRequest` hook's allow is now ignored. The rest of the approval still applies, which is why the action itself proceeds. Your hook isn't broken; only the mode-changing part has no effect there. The change was announced specifically for Cowork cloud sessions, so in that environment don't depend on the hook's allow to switch modes.